"Start import" is the option that opens Claude's memory import flow. In the new memory experience, Claude's improved version of memory from chats, you reach it at **Settings > Your Claude**, or at **Settings > Memory** in the older Settings layout. The flow then displays the recommended prompt for exporting memory from your current AI service, along with a text box where you paste the results. Imports are available on the web and Claude Desktop.